A runbook covering both ways of deploying an MCP tunnel (research preview on Claude Platform), with or without programmatic access, can share its ending, because the last two Helm commands are identical. The review step writes the manifests to a file: `helm template mcp-tunnel oci://us-docker.pkg.dev/anthropic-public-registry/charts/mcp-tunnel --version 2.1.0 -n mcp-tunnel -f values.yaml > rendered.yaml`. The deployment step keeps that release name, chart and version and adds namespace creation to `helm install`:

```bash
helm install mcp-tunnel \
  oci://us-docker.pkg.dev/anthropic-public-registry/charts/mcp-tunnel \
  --version 2.1.0 --namespace mcp-tunnel --create-namespace -f values.yaml
```